Four OAuth 2.0 flows are available to a developer who needs to authorize an app against Zoom. They are called Chatbot, Device Flow, User OAuth and Server-to-Server OAuth, the last often shortened to S2S. This count comes from the OAuth flows guide bundled with the Zoom plugin, a partner-built plugin for Claude that helps people plan, build and debug Zoom integrations and that is kept in the anthropics/knowledge-work-plugins repository on GitHub.